In the back office of a landscaping firm, a bookkeeper has a spreadsheet of crew hours open in Microsoft Excel and wants those figures passed to Paycor's assistant. He uses Claude in more than one place and is unsure where this request belongs.

The Paycor WISE Assistant plugin includes a skill for it, `send-excel-data-to-wise`, and the skill comes with a strict condition. Its description says it is "ONLY for Claude for Excel", meaning the Claude add-in running inside Microsoft Excel, with the workbook open and no file access. In that setting, the skill is used when the user wants to send data from the open workbook to WISE, Paycor's AI-powered assistant. The bookkeeper therefore keeps the workbook open and makes the request from the Claude add-in within Excel, because the skill is not intended for use anywhere else.